**Manual setup for the assistant-ui Managed Agents quickstart?**

After `npm install` in `managed-agents/assistant-ui` of the anthropics/claude-quickstarts repository, it takes three commands:

```bash
ant auth login
ant apply agents environments
npm run dev
```

The first command authenticates with Anthropic. As an alternative, export `ANTHROPIC_API_KEY` and put it in `.env` for the app. The second is a one-time step that creates one agent and one environment (the agent's sandbox) and records their IDs in `claude-lock.json`. The third starts the development server, after which the app runs at http://localhost:3000, where you can drop in `sample_data/sales.csv`.